Rust Analyzer LSP, the Claude Code plugin for the official Rust language server, is used by asking Claude in plain language once it is installed. Its marketplace listing gives four example requests: "analyze this Rust code", "find all references to this function", "go to the definition of this struct", and "check for clippy warnings in my project".